**We're building a chat app that connects to MCP servers. Since the model chooses tools on its own, can we just let calls run silently in the background?**

The Model Context Protocol (MCP) specification, version 2026-07-28, advises against that. For trust, safety and security, it says there SHOULD always be a human in the loop who is able to deny tool invocations. It gives applications three recommendations, each at the SHOULD level. Your interface should make clear which tools are exposed to the AI model. It should show a clear visual indicator whenever a tool is invoked. It should also present confirmation prompts to the user for operations, which is what keeps a person in the loop. MCP leaves the interface pattern itself up to you.